**Four mistaken assumptions of new Claude API telemetry admins**

An admin who manages OpenTelemetry destinations, the OTLP endpoints to which the Claude API sends spans, can be misled by the following beliefs.

*"Exporting `ANTHROPIC_API_KEY` can only help my destination requests."* On the Claude API it can be the reason that adding, changing, or deleting a destination fails. The SDK and the CLI send that key instead of your sign-in or token, so leave the variable unset for these requests.

*"The Console only tells me that something is wrong, not what."* The **Delivery** column holds more than the state name. Hover over **Failing** to read the last delivery error, and over **Disabled** to learn why the destination isn't receiving spans. The state can lag by up to a minute.

*"Anthropic keeps governing the traces after export."* Delivered data is held outside Anthropic by the service you selected, and that service's retention and access controls apply. Spans created by the SDK in your client take their own route: they pass directly from your environment to your exporter.

*"HIPAA status is all or nothing."* API tracing is not HIPAA eligible. That doesn't leave HIPAA organizations with no export at all, because they can export metadata.